**My agent's memory mostly repeats what's in the codebase**

*Claude Fable 5 has a notes directory, and I told it to "write down anything useful". Now it's one giant file restating our repo.*

Replace that instruction with the suggested memory prompt for Claude Fable 5:

```text
Store one lesson per file with a one-line summary at the top. Record corrections and confirmed approaches alike, including why they mattered. Don't save what the repo or chat history already records; update an existing note rather than creating a duplicate; delete notes that turn out to be wrong.
```

It addresses both of your problems. Anything already captured in the repository or chat history is excluded, and the single file becomes one file per lesson, each headed by a one-line summary. The prompt also asks for approaches that worked as well as corrections, with the reason each mattered, and has the model revise or remove notes over time.